**The two clocks on a message thread**

A message thread (beta, Claude Messages API) is a short-lived conversation stored on the server. It expires 5 minutes after its last request, and each response that the API stores starts those 5 minutes over. Deletion follows a second limit: the API removes the thread no more than 1 hour after it was last used. Developers cannot manage it directly, since no API exists to list, read or delete a message thread.